The cap of 1,000 workspaces per organization is Claude Platform's default maximum, and two kinds of workspace are excluded from it: archived workspaces and the default workspace. Once an organization is at the cap, creating another workspace returns a `400` error with the message `Workspace limit reached`. Organizations that need more should contact their account team.